# Conversion table: moving a Claude API Java starter from Gradle to Maven

A team that standardizes on Maven may inherit a Claude API starter built with Gradle. The prerequisites barely change. The Anthropic Java SDK setup still needs JDK 25 or later, Maven replaces Gradle on the `PATH`, and `QuickStart.java` stays in `src/main/java`. What changes is the build file: `pom.xml` takes the place of `build.gradle.kts`.

| Concern | `build.gradle.kts` | `pom.xml` |
|---|---|---|
| Java level | `languageVersion = JavaLanguageVersion.of(25)` in `java { toolchain { } }` | `maven.compiler.release` set to 25 |
| SDK | `implementation("com.anthropic:anthropic-java:3.27.0")` in `dependencies` | one `<dependency>` element |
| Entry point | `plugins { application }` plus `application { mainClass = "QuickStart" }` | not in the file; passed on the command line |
| Repository | `repositories { mavenCentral() }` | no such element in the starter file |
| Run command | `gradle run` | `mvn compile exec:java -Dexec.mainClass=QuickStart` |

The Maven file also states things that the Gradle file leaves out: a model version of 4.0.0, the project's own name and version, and UTF-8 as the source encoding.

```xml
<project xmlns="http://maven.apache.org/POM/4.0.0">
  <modelVersion>4.0.0</modelVersion>
  <groupId>com.example</groupId>
  <artifactId>quickstart</artifactId>
  <version>1.0-SNAPSHOT</version>
  <properties>
    <maven.compiler.release>25</maven.compiler.release>
    <project.build.sourceEncoding>UTF-8</project.build.sourceEncoding>
  </properties>
  <dependencies>
    <dependency>
      <groupId>com.anthropic</groupId>
      <artifactId>anthropic-java</artifactId>
      <version>3.27.0</version>
    </dependency>
  </dependencies>
</project>
```

Two version numbers appear here. `1.0-SNAPSHOT` belongs to the project `com.example:quickstart`, and 3.27.0 belongs to the SDK, the same pin as in the Gradle file. To see which SDK version is current, look up the artifact `com.anthropic/anthropic-java` on Maven Central.